# Mocks, Tracing and Raw Responses Under `anthropic` Python SDK 1.x

Test suites often sit close to the HTTP layer of the Claude API client, and that layer changed in version 1.x of the `anthropic` Python SDK. The SDK now depends on `httpx2` where 0.x depended on `httpx`. The package is the maintained fork of `httpx`, written by the same original author, published by Pydantic at `github.com/pydantic/httpx2`, and versioned on the 2.x line. Its name can look like a typosquat (a malicious package imitating a popular one) to a scanner or a reviewer, yet it is simply what the SDK is built on.

Several common tools work by patching `httpx`: the mocking libraries `respx`, `pytest-httpx` and `vcrpy`, and the instrumentation from OpenTelemetry and Sentry. One call brings them along. Placed at the top of an application's entry point, `httpx2.alias_httpx()` covers those tools and also serves as the alternative to rewriting the application's own `httpx` imports.

```python
import httpx2
httpx2.alias_httpx()
```

Assertions on raw responses need their own edits. A raw response is the object returned through `.with_raw_response`. In 1.x its body accessors are methods: the `.text` attribute is now `.text()`, and `.content` is now `.read()`, in synchronous and asynchronous code alike. The async client adds one more rule, which is that `parse()`, `json()`, `text()` and `read()` are all awaited.

```python
# raw came from an async .with_raw_response call
body_text = await raw.text()    # 0.x: raw.text
body_bytes = await raw.read()   # 0.x: raw.content
```

Fixtures or helpers annotated with `LegacyAPIResponse` need that annotation replaced as well.